A high school guidance counselor wants to point students toward volunteer work, but web searches keep turning up defunct groups and sites she cannot vouch for. She would like one place to look up real charities while chatting with Claude.

The Benevity connector in Claude fits this need. It gives Claude access to Benevity's database of verified nonprofit organizations, so she can discover charitable organizations and research them inside a conversation. After enabling it under Settings > Connectors on her paid Claude plan, she can ask for nonprofits that match a student's interests, and Claude draws on Benevity's verified listings. No Benevity account is required.